A music-licensing tool has an agent that asks the company's code for two things: quick rights-holder lookups and slow audio fingerprint matches. Assuming that replies must mirror the order of requests, the developer built a first-in, first-out queue and flushes it only when the agent pauses. Finished lookups sit behind unfinished matches.

Neither restriction exists in a Claude Managed Agents session that was created with async tools (`async_tools={"type": "enabled"}`, settable only at creation). The client can answer tool calls in any order, and it can answer while the session's status is `running`. Each result names its call, as in this Python SDK example:

```python
client.beta.sessions.events.send(session.id, events=[{
    "type": "user.custom_tool_result",
    "custom_tool_use_id": call.id,
    "content": [{"type": "text", "text": text}],
    "is_error": False,
}])
```

The queue can go: a lookup's answer is sent the moment it is ready. Each call gets at most one result.